Coinbase's multi-cloud strategy with Claude means running the model across different cloud platforms. According to Anthropic's case study, the approach ensures high availability and effective load balancing, enhances security through redundancy, and optimizes performance and cost by managing AI model quotas across those platforms. Varsha Mahadevan, Senior Engineering Manager at Coinbase, said of Anthropic's multi-cloud solution, "It exceeded our performance benchmarks and met all our security requirements, making it the ideal solution."